"Did anyone else get in?" asks the owner of a pet-sitting marketplace after hearing that the matching agent's server used a publicly known example credential. The developer is about to replace that sample server API key on self-hosted Claude Managed Agents (release 0.17.0 or earlier) and restart.

The evidence has to be captured before the restart, which erases the logs needed to check for misuse. On Kubernetes:

```bash
kubectl -n cma-server logs -l anthropic.com/role=server --prefix --tail=-1 > incident.log
```

On Docker Compose, from the running release's Compose directory:

```bash
docker compose logs --no-color > incident.log
```

Logs are only part of the review. In case a stranger used the sample key, the developer revokes every unfamiliar environment key and inspects agents and vault credentials for changes. The documentation in the new release's archive lists further checks for a leaked key.